Owen's team still codes with Claude Sonnet 4.6 in Claude Desktop. After an update he sees that his new Code sessions open in a mode he never selected, and he asks IT what happened.

The mode is Auto mode. For third-party (3P) deployments, Claude Desktop v20.24353.0 (2027-01-05) made new Code sessions on Claude Opus 4.6 and Claude Sonnet 4.6 start in it, as sessions on newer models did. The exception is where the user or a setting has chosen another mode. Owen had never picked one, so the new starting mode applied to him, and he can choose another himself.

An administrator can also set `autoModeEnabled` to `false`. That switch is broad, since it turns Auto mode off for all models, the newer ones included.